`ant`, the Anthropic CLI for the Claude API, reads its arguments in a fixed order: a resource, an optional subresource joined with a colon, an action, and then flags.

```
ant <resource>[:<subresource>] <action> [flags]
```

In `ant models list`, the resource is `models` and the action is `list`. Running `ant --help` lists the available resources, while appending `--help` to any subcommand displays the flags it takes.